**Schema mismatches in batched structured outputs**

*Planning to write every successful batch result straight into a typed table, since structured outputs already enforce my schema. Any check worth adding first?*

Add one: look at the stop reason. When a request in Claude's Message Batches API uses structured outputs, a result of type `succeeded` might, in rare cases, not match your schema. The type tells you the request was successful and a message is included, so check that message before you use it.

On models later than Claude 5.5, a stop reason can tell you when a mismatch happened. In the `.jsonl` results, the `stop_reason` field sits in the `message` object inside each succeeded `result`. Read it for each line before inserting the row.